**Which failures trigger a retry for `client.Messages.New()` in Go?**

*Just 429s, or more?*

More than 429s. For most of its methods, `client.Messages.New()` among them, the Anthropic Go SDK retries these failures:

- Connection errors
- Timeouts
- 408 Request Timeout
- 409 Conflict
- 429 Too Many Requests
- 5xx server errors

The default limit is two retries. If a Claude API response to one of these methods carries an `x-should-retry` header, the SDK obeys it in place of the status code. The list doesn't apply to some create methods, such as `client.Beta.Agents.New()`, which the SDK retries only on a 429 or when it can't connect to the API.